**A cleanup job that always arrives late**

Next season's lookbooks at a fashion house carry a Microsoft classification, and the company prefers that they stay out of claude.ai. A developer's workaround polls upload events every few minutes and messages whoever uploaded a marked file. By then the upload has already happened.

Polling can't fix the timing. The `purview_sensitivity_labels` field in the Compliance API, in beta for Claude Enterprise organizations, reports the Microsoft Purview sensitivity labels that a file had at upload. It is a record to read afterward.

To allow or deny uploads by sensitivity label, use label checks in Inference hooks. The Compliance API field remains useful for reporting on what was uploaded, through Get file metadata, Get chat messages, and the Activity Feed's upload activities. Its values can be changed or removed before upload by anyone who can edit the file.